**Q: What does `"drop_block"` do? I saw it suggested for 400 errors in multi-turn Claude Fable 5.2 sessions.**

It's a value of `prefix_mismatch_behavior`, which decides what happens when you send Claude Fable 5.2 an invalidated thinking block. A block becomes invalid when content ahead of it changes between requests: an edited earlier message, a rebuilt `system` or `tools`, or compaction done on the client.

With the default, `"error"`, the request fails with a 400. With `"drop_block"`, the API drops the block instead. Treat that as a stopgap while you fix the edits, because dropping blocks can raise output tokens. To find the edits, run a session with the `thinking-binding-controls-2026-08-01` beta header and `"drop_block"`, log `input_transformations`, and fix each `prefix_binding_mismatch` entry.